**The console says delivered, but did the app get it?**

A desktop support specialist sees a success status for his Claude for Government configuration profile in the management console. He wants proof from Claude Desktop itself before closing the ticket.

First he launches the app. A connected device offers **Sign in with your organization** on the sign-in screen, and the claude.ai option is hidden if the profile sets `disableDeploymentModeChooser` to true. If only the claude.ai sign-in appears, the configuration did not reach the app.

Next he opens the app's configuration window. On a device that received the profile through the management system, it should be read-only, with a banner noting that the organization manages the configuration. A window that is still editable means no recognized key reached the app, even though the console reports the profile as delivered. The app's diagnostic report shows what it read.